`issuer_url` on a Claude Workload Identity Federation (WIF) issuer serves only as a comparison value when the JWKS (key set) type is `inline`. Anthropic checks it against the `iss` claim of the incoming JWT and makes no attempt to connect to it, so a cluster-internal Kubernetes address works. An issuer that is publicly reachable should be configured with the `discovery` type instead:

```json
"jwks": {"type": "discovery"}
```